Getting Claude Haiku 4.5 or Claude Opus 4.5 to think between tool calls takes two things at once. The request must use extended thinking, which is deprecated, and it must opt in to a beta. Neither model has another route to interleaved thinking, unlike models such as Claude Opus 5.6, where it is on by default within adaptive thinking. The Messages API header that opts in is `interleaved-thinking-2025-05-14`.